A product manager for a screenwriting assistant on the Claude API files a ticket: "Turn on the Anthropic audit records so their staff can no longer read scripts." The developer assigned to it needs to know whether the ticket can be completed as written.

It cannot. Access Transparency, the feature that reports human views of covered content in the Compliance API Activity Feed, is a record of access by Anthropic personnel. It neither grants access nor restricts it. The purposes for which personnel may access content are set by the company's agreement with Anthropic and by the Usage Policies, and they are identical with the feature enabled or not.

The developer can rewrite the ticket as "receive a record of each human view" and point the manager to the agreement and the Usage Policies for what access is permitted.